An internal cost dashboard at a hotel-concierge startup keeps overestimating spend. Its Python code prices every reused prompt token at a flat tenth of the input rate, whichever Claude model handled it.

Those reused tokens are prompt cache reads, and their share of the base input price depends on the model:

```python
READ_SHARE = {
    "Claude Fable 5.2": 0.025, "Claude Mythos 5.2": 0.025,
    "Claude Fable 5.1": 0.025, "Claude Mythos 5.1": 0.025,
    "Claude Opus 5.6": 0.05, "Claude Opus 5.5": 0.05,
    "Claude Sonnet 5.6": 0.05, "Claude Sonnet 5.5": 0.05,
}
DEFAULT_READ_SHARE = 0.10  # other models
```

With these figures, a million cache-read tokens cost $0.25 on Claude Fable 5.1 (2.5% of $10), where the flat rule showed $1.00. Claude Opus 5.6 comes to $0.20 (5% of $4) and Claude Sonnet 5.6 to $0.10 (5% of $2).